**Cheap insurance in an optional-looking field**

An observatory's pipeline publishes a night-log plugin and has never filled in any description for its builds. After one dropped connection, nobody could say which run produced the latest entry, since all runs use one key.

The fix on Claude Platform is to give every Plugins API upload its own `release_notes` value, such as "night-log build 412". After a `5xx` or a missing response, the pipeline compares the stored version's `release_notes` with what it sent. This supplements the `created_by` check, which cannot separate runs that share an `api_key_id`.

For the unlabeled build already in question, the rule is conservative. A `release_notes` of `null`, or doubt for any other reason, means treating the plugin or version as not yours. After Create a version, that leads to a resend, which may leave two identical versions.